Handing over the admin role in a Claude Console organization with a single admin has to happen in the right sequence. If a script first changes that admin's role through the Admin API with `POST /v1/organizations/users/{user_id}`, no admin would remain, so the request is refused with status 400. Giving another person the admin role beforehand avoids the refusal. Code can detect this case by checking whether `error.details.error_code` equals `cannot_remove_last_rbac_role`.